`block_binding` can remain in a harness's requests when a conversation on the Claude Messages API moves from one model to another. The object, nested in `thinking`, sets how preserved-thinking mismatches in replayed reasoning are handled. Two conditions apply. The beta header `thinking-binding-controls-2026-08-01` has to be sent, and each model in the route has to accept the object with the `thinking` type in use. A route that includes Claude Sonnet 5.5 with type `"between_tools"` fails the second condition, since that type rejects the object.